Editing a URL stands in for Claude's dialog box when you check connector sign-up with Claude, a beta feature, on your test server. Using your test Claude account, register the server in Claude as a custom connector and start connecting. The browser then arrives at your authorization endpoint. If it moves on too quickly to catch the address, the browser's network panel has it. Reload that address with `&idp_hint=claude` added to the end.